Imagine Claude reaching a terms-of-service prompt, a cookie acceptance banner, or the final step of a financial transaction while operating a desktop. Each of these requires affirmative consent, so the application should ask a human to confirm before proceeding. Choices that could meaningfully affect the real world deserve that check as well. Anthropic lists this human confirmation among the precautions for the computer use tool.